When a podcast network first connected Claude to its episode archive, the installer chose the name `archive-tunnel`. The person now handling the update sees `mcp-tunnel` in every example command and wonders what to type.

Upgrade commands for an MCP tunnel in Claude Enterprise follow defaults that hold unless a step says otherwise:

- **Helm:** commands use `values.yaml` and the name `mcp-tunnel`.
- **Another install name:** that name replaces `mcp-tunnel` in each step and command for the install, including on linked pages.
- **Docker Compose:** commands run in the install's deployment directory.
- **Argo CD or `kubectl apply`, including Kustomize:** the Helm instructions apply wherever the tool has none of its own.

So this engineer types `archive-tunnel` throughout, and keeps substituting it after following a link to a related procedure such as applying the change or testing with a tool call.